# How to support a transaction with Claude: data rooms, Cowork, Projects and Office

These steps combine tools that Anthropic describes in "Claude for the legal industry." MCP connectors bring a matter's documents, communications and records into Claude.

1. **Give the matter a persistent workspace.** With Projects, a matter team's precedents and prior drafts are retained across every conversation.

2. **Prepare the data room.** The Datasite connector links Claude to a Datasite virtual data room. Claude can set up folder structures, invite users, search documents, track buyer Q&A and audit whether the room is ready.

3. **Work with files held in Box.** Through the Box connector, Claude searches and accesses files, queries documents, creates or updates content, and extracts metadata fields. Existing Box security and access policies remain enforced.

4. **Use Claude Cowork for work that spans many documents.** The legal connectors and plugins are available there. Anthropic's examples are triaging a batch of contracts, clearing a product feature for launch and drafting a board note on regulatory developments.

5. **Automate what recurs.** Scheduled tasks can run work such as intake triage or weekly regulatory update sweeps.

6. **Keep correspondence moving in Outlook.** Claude triages incoming matter work there: it flags contract requests, drafts responses and cover notes, and schedules follow-ups.

7. **Reuse finished work across Microsoft apps.** Claude operates directly inside Word, Outlook, Excel and PowerPoint and carries context across all four. Once a redline is finished in Word, it can become a cover note in Outlook, a closing checklist in Excel or a board summary in PowerPoint without being explained again.